**Add destination in the Claude Console**

Settings > Telemetry destinations > Add destination is the Console path for registering a backend to receive Claude API spans (beta). Only organization admins can use it. After picking a provider or Custom, enter the OTLP endpoint URL as the HTTPS base URL of the backend's OTLP/HTTP endpoint. It must use port 443, a hostname instead of an IP address, and no redirects, and `/v1/traces` must not be appended. Delivery goes only to public HTTPS hosts, which prevents a destination from targeting internal infrastructure.